**Q: I'm putting together a timeline for my team. Were the Fable and Mythos models all named Covered Models on the same day?**

They were not. Anthropic lists three designation dates, and each one pairs a Mythos model with the Fable model of the same version:

- June 9, 2026: Claude Mythos 5 and Claude Fable 5
- August 31, 2026: Claude Mythos 5.1 and Claude Fable 5.1
- November 9, 2026: Claude Mythos 5.2 and Claude Fable 5.2

A Covered Model is a Claude model that Anthropic designates when its capabilities warrant additional safeguards or other treatment. When a model is designated, the Covered Model policies take effect for it on every surface where it is offered.